`platform.claude.com/spending/billing` opens the Claude Console's Billing page, and payment methods for a Claude API account are managed there. For a standard account, the accepted payment methods are major credit cards. The same page also sells credits, with a $5 USD minimum purchase. Enterprise customers can additionally arrange invoicing and other payment methods.